An agent may need a data file to analyze, a GitHub repository to work in, or memory that lasts from one session to the next. Claude Managed Agents (beta) supplies all three by attaching them to the session. Files, GitHub repositories and memory stores attached in this way are collectively called resources.